**I'm new to open source. Why would Anthropic need me to sign something before taking my code for Claude for Financial Advisors?**

The stated reason is clarity about intellectual property. Version 2.2 of the Individual Contributor License Agreement for the Claude for Financial Advisors project says Anthropic must have a signed Contributor License Agreement (CLA) on file from each contributor, to clarify the intellectual property license granted with contributions. According to the agreement, this protects the contributor as well as Anthropic and its users, and it "does not change your rights to use your own Contributions for any other purpose." Be aware that the project's README says the repository is not accepting contributions.